The **Artifacts** toggle, found under **Organization settings > Artifacts** in claude.ai, enables or disables artifacts for a whole organization. Artifacts are the interactive web pages that Claude Code publishes from a session to claude.ai. An Owner on a Team or Enterprise plan operates the toggle. Artifacts are on by default on those plans, except in organizations that use customer-managed encryption keys (CMEK), where they start off until an Owner turns them on.